**Tools, Sub-agents and Hooks in the Claude Agent SDK and Claude Code**

Anthropic's Agent SDK workshop (the GitHub repository anthropics/agent-sdk-workshop) teaches agent building through the Python API of the Claude Agent SDK. Three primitives recur throughout it. As the Python SDK presents them:

- A **tool** is a capability that the model chooses to call in the middle of a turn. The model sees it in its tool list, and the developer defines it with the `@tool` decorator and Python types.
- A **sub-agent** is a worker defined with `AgentDefinition` and invoked by the main agent through the `Task` tool. It has its own isolated context window and sees only the prompt passed to `Task`, not the conversation history.
- A **hook** is a callback that the SDK fires automatically on a lifecycle event, such as `PreToolUse`, `PostToolUse` or `UserPromptSubmit`. The model is not aware of it.

These three primitives are not unique to the SDK. Claude Code rests on the same underlying set of tools, sub-agents and hooks. For a learner, the consequence is that the mental models formed while working with the Agent SDK transfer directly to Claude Code. Someone who has learned to ask whether a behavior belongs in a tool or in a hook can bring that way of thinking along.

Sharing primitives does not make the two products interchangeable for the workshop itself, however. The exercises are specifically about the SDK's Python API, so Claude Code cannot be used in place of the SDK to complete them. A participant does the exercises with the Python SDK and takes the concepts to Claude Code afterward.